The role of a beta header on the Claude API is to grant access to experimental features and new model capabilities that have not yet become part of the standard API. On-demand compaction is one example. This Messages API feature, which lets an application decide when Claude summarizes a conversation, is in beta on select models, so using it takes the `compact-2026-09-04` header.